The release manager at a small telehealth scheduling firm has to sign off on a desktop client that embeds Zoom meetings, and one engineer has picked an Electron version by copying a number from the sample project's README. Should she accept that? The Zoom plugin for Claude, in its troubleshooting notes for the Electron Meeting SDK, advises against relying on that text. The package README both mentions installing Electron `33.0.0` and says the sample app currently does not support Electron 10 or above. Because of that conflict, the plugin's recommended action is to treat the sample README's version text as inconsistent and to validate the choice against official current compatibility guidance before rollout. Her next step is to have the engineer check that official guidance, then approve the release.